Upgrading a Claude project to the new version of projects (beta) copies its project tags, the categories and codes (such as `cost_code` and `CC-1042`) that Claude Enterprise organizations use in beta to report spend. There is a dated exception: projects upgraded on or before November 30, 2026 may need their tags added again. On the new version only the project's creator can tag it, so re-adding the tags falls to that person.